**Threat review: two untrusted strings**

A security reviewer looking at an agent that uses the Claude API's bash and text editor tools can concentrate on two inputs that the model writes and the application executes. Both tools are client-side, meaning the application's own code performs each action, and Anthropic hosts no sandbox for them. Any container or virtual machine around the tools is one the development team hosts.

*The bash `command`.* The reviewer asks for evidence of each control:

- execution in an isolated environment: a container, a VM or a restricted user
- an allowlist of permitted executables, since a blocklist alone is not sufficient
- rejection of the shell operators `&&`, `|`, `;`, `` ` `` and `$()`
- timeouts and resource limits
- a log entry for every command

Operator rejection supports the allowlist: in `ls; rm notes.txt`, a check of the first word alone would see only `ls`.

*The text editor `path`.* The tool `text_editor_20250728` sends one of four commands, `view`, `create`, `str_replace` or `insert`, and each one carries a `path`. The read-only `view` needs validation as much as the three that write. The reviewer looks for a fixed project root and a single gate, ahead of all four commands, that resolves `path` to canonical form with the language's built-in path utilities and verifies that it is still inside the root. In Python that is `pathlib.Path.resolve()` followed by `.is_relative_to(root)`. The gate has to reject escapes through `..`, symlinks, absolute paths outside the root and URL-encoded traversal such as `%2e%2e%2f`. Any call to `open()`, `writeFile` or `unlink` on the raw `path` value is a blocking finding.